A museum's web developer inherited an agent whose saved notes carry an outdated blurb about an exhibition that closed last year. He wants to rewrite the blurb on one container and remove it entirely from another.

Both jobs use the `description` body parameter of the Claude API's beta Update a Memory Store endpoint, `POST /v1/memory_stores/{memory_store_id}`. A memory store is a named container for agent memories. The parameter is an optional string or null, and a new description may run up to 1,024 characters.

To replace the text, he sends:

```json
{ "description": "Visitor questions about the permanent collection" }
```

Passing an empty string clears the description:

```json
{ "description": "" }
```

Neither request works on an archived store, where the update fails with HTTP status 400.